A developer at a recipe-planning startup wants to see, in her observability dashboard, how long each call to Claude takes inside her checkout and meal-suggestion flows. She runs `claude-haiku-4-5-20251001` for quick ingredient swaps and `claude-opus-5-6` for weekly plans, and she worries that only one of them can be monitored.

OpenTelemetry tracing in the Anthropic SDK, called SDK tracing, fits both workloads because it is available on every Claude model. The SDK emits a span, a record of one operation in a trace, for each request it sends. Those spans are produced inside her application, and her own OpenTelemetry exporter ships them to the observability platform.

She upgrades the Python SDK with `pip install --upgrade anthropic`, adds `opentelemetry-sdk` if the app lacks it, and registers a tracer provider before the first call. Switching a flow from one model to another leaves SDK tracing available.